An accounting tool written in Ruby is pinned to an older Claude model, one that predates adaptive thinking. Its developer wants the model to reason through reconciliation puzzles before answering, and has so far only added "think carefully" to the prompt.

Extended thinking fits this need. Older models enable it with a token budget, `thinking: { type: "enabled", budget_tokens: N }`. Two limits apply to N: it must be at least 1024, and it must be less than `max_tokens`. These arguments to `client.messages.create` in the Anthropic Ruby SDK satisfy both:

```ruby
max_tokens: 16000,
thinking: { type: "enabled", budget_tokens: 4096 }
```

The setting needs revisiting on an upgrade. `budget_tokens` is deprecated on Opus 4.6 and Sonnet 4.6, and it returns a 400 on Opus 4.7 and later, Sonnet 5 and later, and Fable / Mythos 5, 5.1 and 5.2.